**Q: My Claude Code plugin agent needs to report results in a particular layout. Where does that go? In the trigger bullets?**

Put it somewhere else. The triggering guide in the agent-development skill of Anthropic's plugin-dev plugin says a trigger scenario should state the trigger condition only, with output format placed elsewhere. The scenario can refer to that other place without repeating its contents. The guide's example does this by pointing to an Output Format section:

```markdown
- **Review.** The user asks for a review. Run the review and report findings as specified in the Output Format section.
```

The bullet names the situation and the action, and leaves the details of the report's layout out.